**Q: We're about to retry an upgrade of self-hosted Claude Managed Agents on Docker Compose, having rolled back to 0.16.x. We archived some sessions in the meantime. Anything to save first?**

Yes, copy those sessions' volumes before you start. The upgrade deletes the volumes of sessions that were archived, deleted, or lost in a database restore. Turning off idle cleanup, which normally removes `/workspace` files after a set idle time, doesn't protect them. The volumes are deleted even with `CMA_SANDBOX_WORKSPACE_KEEP=0` in `.env`.

Until you upgrade, the volumes remain on disk, although releases 0.16.x and earlier don't mount them, so you can still copy the files. Sessions outside those three groups get their files back in `/workspace`, as they were before the rollback.